"How will we know if it's any good?" asks the support lead at a furniture rental company, a week before a developer starts building a chatbot on the Claude API. The developer's only plan was to try a few questions by hand and see whether the answers looked fine.

That question should be settled before any building begins. The developer and the support team define success criteria together and write detailed evaluations with measurable benchmarks and goals.

The criteria fall into two groups. One group measures how well Claude performs its defined tasks: query comprehension accuracy, response relevance, response accuracy, citation provision relevance, topic adherence, content generation effectiveness and escalation efficiency. The other measures the business impact of using Claude for support: sentiment maintenance, deflection rate, customer satisfaction score and average handle time. Each gets a goal, such as 95 percent or higher for comprehension.